To tune a language-tutoring app, its developer wants last month's student conversations. The app calls the Claude API with an API key, and she assumes the organization's event history holds the text.

It does not. The Activity Feed of the Claude Compliance API records resource events, such as authentication and administrative actions, without prompt or response text. For Claude Console workloads, and for Claude API workloads authenticated with an API key, the Compliance API exposes those administrative and resource events but no message content, with a single exception: flagged messages that the Safety Cases API returns.

The chat, message, file, and session endpoints are no alternative, because they serve Claude Enterprise content only. Her practical route is to have the app store the prompts it sends and the responses it receives from now on, and to use the Activity Feed for questions about who changed what.